**Mid-conversation `effort` system message: supported models**

A system message carrying `output_config` inside `messages[]` changes `effort` on the Claude API without invalidating the prompt cache. It sits behind the beta `mid-conversation-output-config-2026-07-01` and has this shape:

```json
{"role": "system", "content": [], "output_config": {"effort": ...}}
```

It is available on Claude Fable 5.2, Claude Mythos 5.2, Claude Fable 5.1, Claude Mythos 5.1, Claude Opus 5.6, Claude Opus 5.5, Claude Opus 5, Claude Sonnet 5.6, Claude Sonnet 5.5 and Claude Haiku 5.5 (thinking on only).